**Q: `BetaSkill` no longer matches my container skills. What happened? (Anthropic TypeScript SDK)**

The name was reassigned in version 0.122.0 (2026-08-27). `BetaSkill` used to be a beta Messages type: the `{type, skill_id, version}` entry in `BetaContainer.skills`. That type was renamed `BetaContainerSkill`, so code that reads container entries should use the new name.

`BetaSkill` then became the name of the Skill object returned by `client.beta.skills.create()`, `client.beta.skills.retrieve()` and `client.beta.skills.list()`. In that role it replaced three types: `SkillCreateResponse`, `SkillRetrieveResponse` and `SkillListResponse`.

The request-side type `BetaSkillParams` kept its name and needs no renaming.